**Q: I'm fairly new to backend work, and my little app runs on Google Firebase. Am I right that with the Firebase plugin for Claude Code I can handle my database, users and hosting without leaving my dev environment?**

Yes. According to its listing in the Claude plugin marketplace, the Firebase plugin connects Claude Code to Google Firebase and lets you do five kinds of work without leaving your development environment. You can work with Firestore databases, manage authentication users, deploy cloud functions, configure hosting and access storage. Your database, your users and your hosting setup all fall within that list. One of the listing's example prompts, "Deploy my Firebase hosting configuration", shows how a hosting task is requested.